A logistics company's chat assistant has grown a dispatcher that hands each question to one of several specialist agents, and the engineer who inherited it wonders whether they all need to exist. Anthropic's GitHub repository anthropics/single-agent-loop-kit, a reference implementation that is not maintained, has a skill for this in `skill/SKILL.md`, named `single-agent-loop`. It takes a codebase where a router or orchestrator delegates to specialist subagents and moves it, in stages, toward one agent loop that loads skills and tools on demand.

The skill is meant for requests to audit subagents, to decide which to fold, merge, keep or call as tools, to fold a subagent into a skill, or to check whether a fold held up. Folding means turning a subagent into a skill and tools inside the main agent. Her question about which specialists should stay is one of those requests.